**Cleaning up without removing other people's skills**

A workspace can hold custom skills for Claude that someone else uploaded, so a cleanup routine should not delete everything it finds. The Claude Cookbook's custom skills notebook solves this in Python by matching names. It lists all custom skills and deletes only three: "Financial Ratio Analyzer", "Corporate Brand Guidelines" and "Financial Modeling Suite". Anything else appears under "Other skills in workspace" and is left untouched. The check compares each skill's `display_name` with the list `notebook_skill_names`, inside the notebook's `review_and_cleanup_skills` helper:

```python
if skill["display_name"] in notebook_skill_names:
    notebook_skills.append(skill)  # eligible for deletion
else:
    other_skills.append(skill)     # reported only
```